**`api_actor` in Claude Tag events**

`api_actor` is the kind of actor found on an Activity Feed event that came from the Claude Tag API. It carries the `apikey_` ID of the organization's Enterprise Admin API key that was used, which ties the recorded change to a key. The Claude Tag API is in beta and available to Claude Enterprise organizations only, and its changes are recorded while the Compliance API is on.